# Troubleshooting raw-schema structured outputs in PHP, Ruby and Rust

These entries cover Claude API requests that use structured outputs, where the response follows a JSON schema, with the schema sent as plain JSON.

**A Ruby lookup finds no text block.** In the Claude Ruby SDK, a block's type is a symbol. Compare against `:text`, not the string `"text"`:

```ruby
text = response.content.find { it.type == :text }.text
contact = JSON.parse(text)
```

**A Ruby field seems to be missing.** The hash from `JSON.parse(text)` is keyed by strings. Use `contact["name"]` in place of `contact[:name]`.

**PHP code wants array access to the result.** Pass `associative: true` to `json_decode()`. Locate the `TextBlock` first, and throw when `$message->content` has none:

```php
$textBlock = array_find($message->content, static fn ($block): bool => $block instanceof \Anthropic\Messages\TextBlock)
    ?? throw new \RuntimeException('Expected a text block in the response.');
$contact = json_decode($textBlock->text, associative: true);
```

**Rust code has no struct for the output.** None is required. The Claude Rust SDK parses the response with `parse_output()`, and the target can be a `serde_json::Value`:

```rust
let contact: Value = response.parse_output()?;
```

**The request returns a 400 error.** Unsupported schema features produce a 400, so remove them. While checking the schema, set `additionalProperties` to `false` on every object and strip keywords outside JSON Schema, such as OpenAPI's `nullable`. Rust programs have a helper for constraints that the API does not support, `minimum` being one: pass the schema through `anthropic::json_schema::transform()` before the request goes out, and those constraints are relocated to the descriptions of the fields.